**The TypeScript reference implementation of MCP SEP-2106**

SEP-2106 is a Standards Track proposal for the Model Context Protocol (MCP), created on 2026-01-06 and now in Final status. It loosened three fields that describe a tool: `inputSchema` declares the arguments, `outputSchema` declares the shape of the result, and `structuredContent` carries the result itself. A reference implementation in the TypeScript SDK demonstrates the looser types. Its code lives on the branch `olaservo/typescript-sdk@sep-834-v1x`, and the npm package is `@olaservo/mcp-sdk@1.25.2-sep834.4`.

The three fields were relaxed to different degrees. Tool arguments are objects, so `inputSchema` retains `type: "object"` in the reference implementation. Any additional JSON Schema property is now allowed beside it, including composition keywords such as `oneOf` and `anyOf`, which combine several subschemas into one rule.

The output side has no object requirement. An `outputSchema` can be any valid JSON Schema object, so it can describe an array, a primitive, an object or a composition. The value in `structuredContent` can likewise be any JSON value: an object, an array or a primitive.

One obligation comes with that freedom. Clients written before the proposal may reject `structuredContent` that is not a JSON object. To remain interoperable with them, a server that returns an array or a primitive there must also emit a `TextContent` block holding the serialized JSON, which such clients can read instead.

As a Final proposal, SEP-2106 records the design as it was accepted. Later protocol changes are not reflected in it, and the current MCP specification holds the authoritative requirements.